**Diagnosing a blocked search or fetch**

If an agent cannot reach a site, several limits could be responsible. The tool has a domain list, the organization has web search and web fetch settings in the Claude Console, and a `limited` cloud environment adds its allowed hosts. A fetch is also refused for any URL that has not yet appeared in the session. These limits govern `web_search` and `web_fetch` in Claude Managed Agents (beta), two tools that run on Anthropic's servers instead of in the sandbox.